**Q: Is Canopy's layout built on an 8px base unit? And how tall are the buttons?**

The base unit is 4px, not 8px. The Canopy build plan in Anthropic's archived riv2025-long-horizon-coding-agent-demo repository lists standard spacing steps of 8, 12, 16, 24 and 32px. Its border radii come in three sizes: 4px small, 8px medium for cards and dropdowns, and 12px large for modals. Buttons are 36px tall by default, with a 32px small size and a 40px large size. Five button styles are defined: primary, secondary, ghost, danger and disabled.